**Q:** Our app's Stop button sends a plain `user.interrupt` to the Claude Managed Agents session. If someone clicks it while the agent is waiting on its advisor, the advisor finishes and hands over its advice anyway, doesn't it?

**A:** It doesn't. A `user.interrupt` with no `session_thread_id` is session-level, and in Managed Agents (beta) it behaves as usual during a consultation: the whole session halts, meaning every thread, primary included. The advisor thread, where the advisor model was working out its mid-turn guidance, is terminated and no advice is delivered.

If you want a control that drops only the consultation, send a `user.interrupt` that carries the advisor thread's `session_thread_id`. That abandons the consultation without failing the turn, and the agent continues after a generic notice.